**Q: If our organization turns off "Always allow" for connector tools in Cowork, will members get an approval prompt for every single tool, even lookups?**

The setting reaches only connector tools that can make changes. While "Always allow" is enabled, a member can approve such a tool once and allow its later uses automatically. After the organization disables it, each use of a connector tool that can make changes requires approval. Read-only connector tools are not affected by this setting in either state.

The Claude Compliance API records the switch as `org_cowork_mcp_always_allow_enabled` or `org_cowork_mcp_always_allow_disabled`. Both names work in the `activity_types[]` filter of `GET /v1/compliance/activities`.